**MDM policies as a delivery route for Claude Code managed settings**

MDM policies can carry Claude Code managed settings, the organization-wide policy that includes plugin keys like `enabledPlugins`. The format depends on the operating system. On macOS, the policy is a plist, and each settings key becomes a top-level key of that plist. On Windows, the entire JSON document is kept as a single string in a registry value. MDM is one of three delivery mechanisms, the others being server-managed settings and the managed settings file.